# Design note: granting a developer access to Claude in Amazon Bedrock

**Audience:** the AWS administrator. **Scope:** calls to Claude through the bedrock-mantle endpoint of Amazon Bedrock, with sign-in through IAM Identity Center, AWS's service for signing in.

**The role.** The developer calls Claude as a role, which is a set of permissions in an AWS account. The admin starts by creating a permission set in IAM Identity Center. A permission set holds the policies that list what a role may do. To it the admin adds `AmazonBedrockMantleInferenceAccess`, a managed policy that AWS provides to allow calls to Claude in Amazon Bedrock. Assigning the permission set to the developer, in the account they will call Claude from, creates the role there and names it after the permission set.

**First use of a model.** The first call to each Claude model in an account can start a subscription to that model through AWS Marketplace, AWS's store. For that call to work, the same permission set needs:

- `aws-marketplace:Subscribe`
- `aws-marketplace:Unsubscribe`
- `aws-marketplace:ViewSubscriptions`

The account must also have a payment method set up for AWS Marketplace purchases.

**Cleanup.** The three Marketplace permissions matter only for a model's first use in the account. The admin can take them out of the permission set after the subscription is complete for every model the account will use, not merely for the first one.

**Handoff.** The developer cannot sign in until the admin supplies four details:

1. Which AWS account to use.
2. The name of the role.
3. The IAM Identity Center start URL, the web address for signing in.
4. The AWS Region that hosts IAM Identity Center.